`scripts/export_parser.py` in Anthropic's instrument-data-to-allotrope skill (bio-research plugin) generates a standalone Python parser script that scientists can hand off to data engineers. An example command:

```bash
python scripts/export_parser.py --input "data.csv" --vendor "VI_CELL_BLU" --output "parser_script.py"
```

The skill describes the exported script as having no external dependencies beyond pandas/allotropy, including inline documentation, able to run in Jupyter notebooks, and production-ready for data pipelines.